The deploy pipeline for a restaurant-reservations agent ends with a simple test: if saving the agent succeeds, its geography setting counts as approved for good. The agent is on Claude Managed Agents, with this `model`:

```json
{"id": "claude-opus-5-6", "inference_geo": "us"}
```

`inference_geo` pins the geography that serves the agent's model requests, and a successful save is only the first of three checks. The pin is validated against `allowed_inference_geos`, the workspace's allowlist of geographies:

1. when the agent is saved,
2. when a session is created from the agent,
3. on every turn that the session serves.

A pin that passed at deploy time can therefore fail later. If the allowlist narrows to exclude it, new sessions can't be created from the agent and running sessions refuse further turns. The developer should handle a refusal at session creation and at each turn, as well as in the pipeline.